`permission_policy` for the web search tool sits at `tools.agent_toolset_20260401.configs.web_search.permission_policy` in the Anthropic Terraform provider's `anthropic_beta_agent` resource, which defines a Managed Agents agent. This optional block controls whether web search tool calls are auto-approved or require confirmation. It offers three options, each written as an attribute object with no fields of its own: `always_allow`, `always_ask` and `auto`.

```terraform
# inside tools.agent_toolset_20260401.configs.web_search
permission_policy = { always_ask = {} }
```